The founder of a small fintech firm thinks of a letter to an agency as informal feedback and plans to send her views on a proposed rule that afternoon. Because her role is set to Non-lawyer, the `comments` skill in the regulatory-legal plugin of Anthropic's claude-for-legal repository gives her a warning before a "filing" decision is logged. It says that submitting a comment or response to a regulator has legal consequences, and it gives three reasons: "It's a public statement of the company's position, it's on the record in the rulemaking or enforcement matter, and positions taken here bind the company and can be used against it in subsequent proceedings." The warning then asks whether she has reviewed this with an attorney, and it takes an explicit yes to proceed.